A library's catalog tool turns scanned book blurbs into structured records. On Claude Haiku 4.5 it capped reasoning tokens, lowered randomness, and wrote the opening brace of Claude's answer itself to force JSON. Pointing it at Claude Haiku 5.5 broke it.

All three habits draw a 400 from the Claude API on Claude Haiku 5.5, and each has a replacement. For `budget_tokens`, use adaptive thinking with an effort level:

```json
{
  "thinking": {"type": "adaptive"},
  "output_config": {"effort": "medium"}
}
```

For non-default sampling parameters, such as a changed `temperature`, remove them. For assistant prefill, which means ending `messages` with a partly written `assistant` message for Claude to continue, end `messages` on a `user` turn and use structured outputs to get the record format. Fixing only one habit leaves the request failing on the other two.